**Q: Sorry if this is basic, but when a shopping agent built with the commerce-builder plugin shows a product with its price, who writes that number? Does the model fill it in?**

The number comes from server records. The commerce-architecture skill of the commerce-builder Claude Code plugin says not to let the model author a price, a figure, or a term, because components are joined from server records. The commerce-ui-tools skill covers this.

In the reference agents of anthropics/commerce-agents, the model ends a turn with text plus presentation calls, and the components are joined with the server's data. For a figure that the platform cannot supply, the repo's `docs/backends.md` says what a backend should return.